Anthropic's identity in your AWS CloudTrail logs depends on the resource, for Enterprise Frontier Safeguards (beta) on Claude Platform on AWS. On the S3 bucket side, every `AssumeRole` call into the IAM roles your setup created should come from the Anthropic AWS account your setup file named; the Claude Console's setup files name `804820989669`. On the customer-managed key side, calls from outside your team should have `userIdentity.invokedBy` equal to `aws-external-anthropic.amazonaws.com`. Report any other caller to your Anthropic account team.